**The authentication history page in the Claude Console**

The authentication history page, at `https://platform.claude.com/keys/workload-identity?tab=history`, shows the deny reason for a failed Workload Identity Federation (WIF) token exchange. It matters because the Claude API's response to such a failure can be opaque: HTTP status `401`, error type `authentication_error`, and only the message `Authentication failed`. A developer debugging a Kubernetes pod that receives this response opens the page to learn why Anthropic refused the exchange.